Fast mode for Claude Opus 5.6, which raises output tokens per second by up to 2.5x, is priced differently across the two Google Cloud offerings. On Claude Models on Google Cloud (Anthropic managed), Anthropic's prices apply: $8 per million input tokens and $40 per million output tokens. On Claude Models on Google Cloud (Google managed), Google Cloud sets fast mode prices, and that includes the price for Claude Opus 5.6.